**Missing dictation, cross-app work, or PowerPoint icon search in the Claude Office add-in**

A user who can't find dictation, can't work across apps, or has no icon search in PowerPoint may be seeing a limit of how the add-in connects. The same goes for a Connectors list that holds only the admin's configured MCP servers. These limits apply when Claude for M365 runs through Amazon Bedrock, Google Cloud Vertex AI, Microsoft Foundry, or an LLM gateway. The route to those features is a conversation with the admin about using a Claude account sign-in.